Firmware-update servers at an e-bike maker are written in Rust, and an engineer wants one to have Claude summarize changelogs. She added a single dependency, pasted an example `main`, and found the `#[tokio::main]` attribute had no crate behind it.

Anthropic's Rust SDK is in beta and is published on crates.io as `anthropic`. Setting it up takes two commands:

```bash
cargo add anthropic
cargo add tokio --features macros,rt-multi-thread
```

The second one is the step she skipped. The SDK's example request is awaited inside an async `main`, which is marked `#[tokio::main]` and returns `anthropic::Result<()>`:

```rust
use anthropic::Client;

#[tokio::main]
async fn main() -> anthropic::Result<()> {
    let client = Client::from_env()?;
    // build and await the request here
    Ok(())
}
```

With `tokio` added using the `macros` and `rt-multi-thread` features, the project matches that setup. The beta label is worth recording in her project notes.